**I added `autoConnect` to a managed MCP server in Claude Desktop on 3P and now the entry doesn't load at all. What did I miss?**

Probably a required companion field. `oauth.autoConnect`, which signs people in without a Connect press when the identity provider can do so with no prompt, depends on three things in the same `oauth` object of the `managedMcpServers` entry:

1. It needs `clientId`.
2. It needs `scope`, which must include `openid` unless `authFlow` is `broker`.
3. It needs `tenantId`, one `authorizationServer`, or `authorizationUrl` together with `tokenUrl`.

If any of the three is missing, the entry is not loaded. This example meets all of them:

```json
{
  "oauth": {
    "clientId": "<client-id>",
    "scope": "openid <api-scope>",
    "authorizationServer": ["https://idp.example.com"],
    "autoConnect": true
  }
}
```